**Q: In my console app I want Claude's reasoning lines labeled so they don't blend into the final answer. What's the Java loop for that?**

A Claude API response holds a list of `ContentBlock` objects, and thinking and answer text arrive as different block variants. Loop over `.content()` and check both accessors on every block:

```java
for (ContentBlock block : client.messages().create(params).content()) {
    block.thinking().ifPresent(t -> System.out.println("[thinking] " + t.thinking()));
    block.text().ifPresent(t -> System.out.println(t.text()));
}
```

Each accessor returns an `Optional`, so a lambda runs only when the block is that variant. Reasoning gets the `[thinking]` prefix and the answer prints plain.

On Fable 5/5.1/5.2, Mythos 5/5.1/5.2, Opus 4.7+ and Sonnet 5+, thinking text is empty by default. Opt in when building `params`:

```java
.thinking(ThinkingConfigAdaptive.builder().display(ThinkingConfigAdaptive.Display.SUMMARIZED).build())
```